**Building PayPal payments, subscriptions and invoices with Claude**

Developers who want to integrate PayPal payments, subscriptions, invoices or disputes while working with Claude can look to the Claude plugin marketplace on claude.com. A plugin there covers those areas and more, and it works through two things: PayPal's APIs and PayPal's MCP (Model Context Protocol) server. The plugin is named simply PayPal, and the marketplace presents it as a development plugin for Claude.